**Reference: the seven data-sanity checks in Claude for Financial Advisors**

The plugin's portfolio-rebalance-review skill screens holdings through a data-sanity gate before drift analysis, the comparison of current allocation with a target. The `holdings-sanity` subagent normally runs these checks. A mark is a position's valuation, and a sleeve is an asset-class bucket.

- **Temporal** flags a position whose valuation date comes before its first funding or contribution transaction.
- **Magnitude** flags a gain that looks implausible for the asset type and time held, such as a private fund up several multiples within months of being funded. The mark is confirmed with the advisor before use.
- **Aggregation** flags a sleeve or household return materially inconsistent with the sum of its parts. One position driving the whole household return while everything else is flat or negative is a signal, not a fact.
- **Reconciliation** compares the holdings total with the reported portfolio value.
- **Completeness** flags a position lacking cost basis, quantity or an asset-class/sleeve tag, so that it is not silently excluded from drift or tax calculations.
- **Staleness** flags a mark whose as-of date is materially older than the rest of the portfolio, a common case with private or illiquid holdings.
- **Duplication** flags exposure that may appear twice: a fund-level position pulled together with its lookthrough decomposition (the fund's underlying constituents), or a held-away account already visible through the primary connector.

Results come back as a flag table plus an explicit list of passed checks. The table's `Contaminates` column says which downstream figure each problem feeds. A `FLAGS` verdict allows the review to continue with caveats, whereas `BLOCKING` marks a problem that would corrupt the drift table and has to be settled with the advisor first. Because the subagent never repairs data, drops positions or estimates missing fields, the decisions remain open. Claude must report any tripped check and name the drift % or performance % conclusions that depend on it.